The `description` of an Agent Skill (a package of instructions and resources for Claude) has two jobs: stating what the Skill does and stating when to use it. Claude matches the request against this frontmatter field to decide whether to trigger the Skill. The `pdf-processing` example does both:

```yaml
---
name: pdf-processing
description: Extract text and tables from PDF files, fill forms, merge documents. Use when working with PDF files or when the user mentions PDFs, forms, or document extraction.
---
```

Its first sentence lists the capabilities, and its second names the occasions for use.